**Questions and answers: App Attest and API keys on Claude Platform**

*What ways of authenticating does Claude Platform offer?*
API keys, App Attest, Workload Identity Federation and CLI sign-in are all among its authentication options. The answers below cover two of them, API keys and App Attest, because an iOS or macOS developer may use both on one project.

*What does App Attest do?*
It lets genuine installations of a registered iOS or macOS app call the Claude API from the device. The app ships no API key, and its developer operates no proxy. Apps use it through the Claude for Foundation Models Swift package, which is in beta and requires the OS 27 betas. The package's APIs might change during the beta.

*When does such a project still need an API key?*
During development in the Simulator. App Attest requires a physical device with a Secure Enclave, so Simulator builds authenticate with an API key.

*Can an attested app reach every model that the organization can?*
No. It can call any Claude model that is available to all customers. It cannot use relaxed safeguards or models that need special access, such as Claude Mythos models. Because anyone can install the app, this limit applies even when the organization has that access through the Cyber Verification Program or a similar program.

*How is access cut off for a compromised or retired app?*
The integration is revoked on the App integrations page of the Claude Console. Revocation is permanent and covers every bundle ID in the integration. Outstanding tokens are revoked, and devices can no longer request new ones. Restoring access takes a new app integration and an app update that uses its client ID.